**`disabledBuiltinTools`, `builtinToolPolicy`, `allowedWorkspaceFolders`, and `scheduledTasksEnabled`**

These are examples of the settings that limit what Claude can do in a task when Unified Claude is on in Claude Desktop on third-party platforms (3P). Unified Claude puts quick chats and longer agentic tasks in one **Claude** tab. A task is a conversation in that tab in which Claude has more tools than in a chat: it can create and change files in folders the user attaches, and it can create scheduled tasks. Administrators use these four keys, among others, to narrow those abilities.